Before each test of his team's release-notes plugin for Claude Code, Tobias creates a throwaway git repository and a few sample files by hand. He wants that preparation to happen the same way every time.

`claude plugin eval`, available in Claude Code v2.1.269 or later, does it with a scaffold script. Tobias writes a Bash script in the case directory, the folder that holds the test's `prompt.md`, and names it under `context.scaffold_script` in `case.yaml`:

```yaml
schema_version: "1.1"
name: release-notes
context:
  scaffold_script: fixture.sh
```

Naming the script isn't enough, because it executes only when the flag is present:

```bash
claude plugin eval . --scaffold
```

The script runs as Tobias himself, outside the agent's sandbox. He should therefore pass `--scaffold` only for suites that he or his organization wrote.